**Which names does my rollback script need for 0.14.0?**

*I wrote a runbook for self-hosted Claude Managed Agents using the current names, `cma-server` and `cma-server-admin`. If we have to go back to 0.14.0, does it run unchanged?*

No, both names need to change for that target. Rollback commands must use the names of the release you're returning to, and two renames matter:

| Rolling back to | Current name | Name to use |
| --- | --- | --- |
| 0.15.0 or earlier | `cma-server` (Compose service) | `cma-onprem` |
| 0.14.0 or earlier | `cma-server-admin` (command) | `cma-onprem-admin` |

Release 0.14.0 falls under both rows, so your runbook needs `cma-onprem` for the Docker Compose service and `cma-onprem-admin` for the admin command. For a rollback to 0.15.0, the first row is the one that applies.